**Q: I've built models for years and was taught never to bury a growth rate inside a formula. Does Anthropic's xlsx skill hold to the same rule?**

It does. For financial models, Anthropic's xlsx skill puts every assumption in its own labeled cell, which the formulas then reference. The first line below follows the rule, and the skill says never to write the second:

```
=B5*(1+$B$6)
=B5*1.05
```

Two other structural rules accompany it. Formulas stay consistent across every projection period, since the skill calls a lone edited cell mid-row the commonest silent error. Denominators that can be zero are guarded. All three rules apply unless the user says otherwise or the existing file already does something else.